**Q: I'm new to Claude and curious about something. When Anthropic adds another way to use Claude, does it assume the risks stay the same as before?**

No. Anthropic expects the opposite: as it launches new ways for people to interact with Claude, it anticipates that new types of potential harm will appear. The examples it names are generated misinformation, objectionable content and hate speech, and it leaves the list open by including other misuses as well. Anthropic is actively investing in and experimenting with additional safety features for users, and it works to mitigate harm while still offering helpful tools to a wide audience.